**Q: Is Enterprise Frontier Safeguards one of Anthropic's HIPAA-eligible services? I'm guessing yes, given that nothing is retained.**

That guess is wrong. Enterprise Frontier Safeguards (EFS), Anthropic's beta Zero Data Retention offering for eligible organizations, is not a HIPAA-eligible service. Your Business Associate Agreement (BAA) with Anthropic doesn't cover it either.

The rule that follows is strict: do not send protected health information (PHI) to a workspace that uses EFS. Zero Data Retention and customer-owned storage don't change this. On Claude Platform, EFS applies to every request to every model in a workspace where it's enabled, so a workload containing PHI must not run in that workspace with any model.